**I'm scripting a health check for the local MCP tunnel demo. What numbers do I assert on?**

Assert on one and four. After startup, the MCP tunnels quickstart for Claude Platform (research preview) expects these counts from its two tunnel containers:

```bash
docker compose logs mcp-proxy | grep "route configured"
docker compose logs cloudflared | grep "Registered tunnel connection"
```

The first command should match one line, the `route configured` entry for `echo`, which is the only route in the quickstart's proxy config. The second should match four `Registered tunnel connection` lines. Build a retry into the script as well, since the containers need a few seconds and early runs may print nothing. The commands above are the macOS and Linux form.